A studio that builds booking software for hotels serves some clients from AWS and others from Google Cloud. The team wants an autonomous agent that reconciles room inventories, and they wonder whether the choice of cloud rules out Anthropic's agent feature.

Claude Managed Agents, the Claude Platform feature for creating autonomous agents that run tasks in sessions, is offered on four platforms:

- Claude API
- Amazon Bedrock
- Claude Platform on AWS
- Claude Models on Google Cloud (Anthropic managed)

The status is beta on every one of the four. For the AWS clients there are two listed options, Amazon Bedrock and Claude Platform on AWS, which are separate platforms. For the Google Cloud clients the listed option is Claude Models on Google Cloud (Anthropic managed). The studio can also use the Claude API directly, again in beta.